**The anatomy of a SOQL statement**

SOQL is the query language that the Salesforce REST API runs through `GET /query`. The API reference in the salesforce plugin of Anthropic's claude-tag-plugins repository lays out its clauses in this order, with brackets marking the optional parts:

```
SELECT fieldList [, (childSubquery)]
FROM objectType
[USING SCOPE filterScope]
[WHERE conditions]
[WITH SECURITY_ENFORCED]
[GROUP BY fieldGroupBy [HAVING condition]]
[ORDER BY fieldOrderBy [ASC|DESC] [NULLS {FIRST|LAST}]]
[LIMIT n]
[OFFSET n]
[FOR {VIEW | REFERENCE | UPDATE}]
```

`USING SCOPE` follows `FROM` and takes one of `everything`, `mine`, `mine_and_my_groups`, `my_territory`, `team` or `delegated`.

Conditions in `WHERE` are built from `=`, `!=`, `<`, `<=`, `>`, `>=`, `IN (...)` and `NOT IN (...)`. `LIKE` matches with the `%` wildcard and applies to strings only, while `INCLUDES` and `EXCLUDES` serve multi-picklist fields. Conditions combine through `AND`, `OR` and `NOT`, with parentheses for grouping. A condition can also hold a query of its own, which forms a semi-join or anti-join, as in `WHERE AccountId IN (SELECT AccountId FROM Opportunity WHERE ...)`.

After the filter comes `WITH SECURITY_ENFORCED`, which enforces field- and object-level security. The query throws an error if it references a field that the user cannot see.

The language also supplies functions. Those for dates include `CALENDAR_YEAR()`, `CALENDAR_MONTH()`, `CALENDAR_QUARTER()`, `DAY_IN_WEEK()`, `DAY_ONLY()`, `HOUR_IN_DAY()`, `FISCAL_YEAR()` and `FISCAL_QUARTER()`. Alongside them are `FORMAT()`, `CONVERTTIMEZONE()`, `convertCurrency()` and `toLabel()`, the last of which gives a picklist's label in place of its API value.

Two of the closing clauses come with cautions. `OFFSET` cannot exceed 2000 and should be avoided for deep paging. `FOR UPDATE` locks the returned rows for the transaction, which is rarely useful over REST.